**Language picker in a support widget built on Claude**

*Our help widget has a dropdown for English, French and Swahili. Should each option route to its own bot?*

A single bot is enough: one customer support chatbot built on Claude can serve customers in many languages. Multilingual support is available on every Claude model and is always on in the Messages API. When users pick a language at runtime, interpolate that choice into the system prompt rather than relying on Claude to infer it from the message. In Python:

```python
client = anthropic.Anthropic()
language = "Swahili"  # value from the dropdown

message = client.messages.create(
    model="claude-opus-5-6",
    max_tokens=1024,
    system=f"Always respond in {language}, regardless of the language the user writes in.",
    messages=[{"role": "user", "content": "How do I reset my password?"}],
)
```

Performance varies by language, so test each dropdown option.